A person who wants polished decks and dashboards from Claude often ends up writing long prompts and going through round after round of refinement. The approach works, because clear instructions and examples lead to strong visual designs, but repeating it for every request is time-consuming and context-heavy. The alternative is to capture the design process a single time and then trigger it quickly in whichever conversation needs it. Claude's feature for this is Skills, which depends on code execution and file creation being enabled under Settings > Capabilities > Skills.